Cost per completed task counts what you spend, failed attempts included, for each task that actually gets done. When choosing among Claude models, price every candidate this way on your own traffic instead of comparing per-token rates. The candidate list should also contain a stronger model at a lower effort level (effort is a setting that trades cost for intelligence). A more capable model can finish a task with less work, which can offset much of its per-token premium.